# Onboarding note: shared base classes in our Claude structured outputs schemas (Java)

Welcome to the team. Our extraction jobs use structured outputs on the Claude API, and the Claude Java SDK derives each JSON schema from a Java class. Several of our classes extend a common base, so here is how to read one.

```java
import com.fasterxml.jackson.annotation.JsonIgnore;

static class CatalogEntry {
    public String name;
}

static class Plant extends CatalogEntry {
    private String soilType;
    private int cacheSlot;

    @JsonIgnore
    public String reviewer;

    public String getSoilType() {
        return soilType;
    }
}
```

A schema derived from `Plant` yields output like this:

```json
{ "name": "fern", "soilType": "peat" }
```

Each member ends up in or out for its own reason.

`name` is inherited. Inheritance gives flat JSON, so the key sits at the top level and nothing called `CatalogEntry` wraps it.

`soilType` is `private`, yet it appears. With no annotations, the SDK includes properties represented by `public` fields or `public` getter methods, and here it derives the name `"soilType"` from `getSoilType()`.

`cacheSlot` is absent because it is non-`public` and no getter exposes it. Adding a `public` getter for it would put it in the schema, so check new getters during review.

`reviewer` is `public` and would normally be included. Jackson's `@JsonIgnore` keeps a `public` field or getter out.

One caution applies when you hide members: a class must still define at least one schema property. If all `public` members are ignored and nothing else supplies a property, you get a validation error.